During a gradual migration, an application may call an old and a new Fable side by side. Requests to Claude Fable 5 and Claude Fable 5.1 count against one shared rate-limit pool, while requests sent to the newest release count against a separate limit. A plan that depends on Priority Tier fits neither Claude Fable 5.1 nor the release with the separate limit, which is Claude Fable 5.2 (`claude-fable-5-2`).